**Q: At what point do I escalate `Local sessions are not available.` to Anthropic, and what should I send along?**

Give it another run first. If every Compliance API call for local sessions (sessions on users' machines), including `GET /v1/compliance/apps/sessions/local`, returns this 404 message, the endpoints are unavailable to your parent organization, and that can be temporary. Leave your queued session IDs in place and try again on your next scheduled run.

Should the response persist, contact your Anthropic representative. Include the value of the `request-id` response header, which Compliance API error responses carry, so log it when the error occurs. Changing keys, scopes, or settings in the meantime has no effect on this response.